A novelist's brother is building her a local helper so Claude can work with her manuscript folder. His first sketch is one do-everything file tool, and she worries about losing chapters to a mistake.

The security reference of the `build-mcpb` skill, in Anthropic's `mcp-server-dev` plugin, recommends that local MCP servers be read-only by default, with read and write split into separate tools. Its reasoning is that most workflows only need read, and a read-only tool can't be weaponized into data loss no matter what Claude is tricked into calling it with. The example layout is:

```
list_files   ← safe to call freely
read_file    ← safe to call freely
write_file   ← separate tool, separate scrutiny
delete_file  ← consider not shipping this at all
```

For the manuscript folder, he can start with the two read tools, treat writing as its own carefully reviewed tool, and consider leaving deletion out.